Teams that move a Claude Managed Agents integration from a server-sent events (SSE) stream to webhooks cannot carry their event-name constants across. An idle session appears on the stream as `session.status_idle`, but a webhook reports it as `session.status_idled`. For outcome grading, the stream has `span.outcome_evaluation_end` and the webhook has `session.outcome_evaluation_ended`, with a different prefix as well as a different ending. The two vocabularies are distinct namespaces, and webhook code should compare only against webhook `data.type` values.